**Q: I evaluate model lineups for my team. Which Claude models was Copy.ai running, and had the company been on Claude for long?**

At the time of Anthropic's case study, Copy.ai was using all three Claude 3 models. Co-founder Chris Lu put it this way: "Now, we're excited to be using all Claude 3 models: Opus, Sonnet, and Haiku." He also described the go-to-market AI company as an early adopter of Claude and said it had been significantly impressed with every version Anthropic released. In his assessment, "Each version of Claude has delivered more accuracy, speed, and task performance."